**Q: I get asked every week how much we still owe our contractors, and now and then somebody wants to know where their money went. Which part of the Wingspan plugin for Claude handles that?**

That is the job of `checking-payments`. This component of the Wingspan plugin looks up two things: what a company owes its contractors through Wingspan, and what has happened to a particular payment. Its description gives sample questions that it is meant for, including "what do we owe", "what did we pay last month" and "how much is outstanding". Your weekly total falls under the first kind of lookup, and tracing one contractor's payment falls under the second.